Most mornings, a university lab's sysadmin finds that her overnight Claude Opus 4.7 agent failed at nearly all the tough shell jobs she queued, and each failure still billed tokens. She has been trimming prompts to make attempts cheaper.

For work where the older model mostly fails, the pass rate decides what an upgrade saves. Anthropic's Terminal-Bench 3 results at `high` effort, where an agent works alone on a task and tests check the result, show this:

| Model | Tasks solved | Cost per solved task |
| --- | --- | --- |
| Claude Opus 4.7 | 7% | $183 USD |
| Claude Opus 4.8 | 15% | $63 USD |
| Claude Opus 5 | 41% | $28 USD |

The opposite case exists too: where older models already solve most tasks, the cost of each attempt decides the saving. Her jobs resemble the first case, so she tests a newer Opus model and compares cost per solved task.